**For running Claude Code on Amazon Bedrock in production, I was going to make a long-lasting API key so it doesn't keep expiring. Good plan?**

AWS advises the opposite. An Amazon Bedrock API key, the bearer token that Claude Code can use in place of AWS credentials, comes in two types. Short-term keys are good for up to 12 hours, and AWS favors them over long-term keys in production environments. Long-term keys stay valid until an expiration date that you choose, and AWS recommends them for exploration only. Whichever type you hold, Claude Code reads it from the same variable:

```bash
export AWS_BEARER_TOKEN_BEDROCK=your-bedrock-api-key
```